**Q: I'm on a MacBook. I assume `claude-security --tui` works anywhere Node does?**

It doesn't. The full-screen view of the Claude Security plugin for Claude Code depends on the `claude-security` command, which runs on Linux or Windows. It does not run on macOS, and WSL 2 is not supported either.

On a supported system, the view also needs Node.js 18 or newer on your `PATH`. Use version 22.13 or newer if you can, because its permission model is more complete. You can see which version you have with:

```
node --version
```